**Q: I was going to give the IAM role for Claude Code GitHub Actions just `bedrock:InvokeModel`. Is that the full policy?**

The policy is broader than that one action, though still scoped. When Claude Code GitHub Actions runs through Amazon Bedrock, the IAM role that trusts GitHub's OpenID Connect (OIDC) provider gets a scoped invocation policy granting four Bedrock actions:

- `bedrock:InvokeModel`
- `bedrock:InvokeModelWithResponseStream`
- `bedrock:ListInferenceProfiles`
- `bedrock:GetInferenceProfile`

The same policy also includes two `aws-marketplace` subscription actions. Attach it to the role whose ARN you store as a repository secret. This invocation policy is separate from the role's trust policy, which you limit to your repository with a subject condition such as `repo:your-org/your-repo:*`.